Where a picture currently lives points to the source type to use in the Claude API C# SDK. If your program holds the bytes, encode them as base64 and choose `Base64ImageSource`. If the picture has a web address, choose `UrlImageSource`. If you have a Files API id for it, choose `FileImageSource`. Whichever of the three you pick is assigned to `Source` on the same block type, `ImageBlockParam`.

```csharp
var image = new ImageBlockParam
{
    Source = new UrlImageSource { Url = "https://example.com/skyline.jpg" },
};
```